A new hire at an event-planning startup is asked to work on the agenda generator, which calls Claude through the company's Google Cloud project. The administrator searches the project's permissions for Vertex AI roles to grant, assuming that any Claude access on Google Cloud goes through them.

The startup subscribes to Claude Models on Google Cloud (Anthropic managed), the Anthropic-operated Claude API, and access to it is controlled in Google Cloud IAM (identity and access management) with three roles of its own:

```text
roles/claude.admin
roles/claude.user
roles/claude.viewer
```

Vertex AI, the separate offering that Google operates, relies on Google's own roles for Vertex AI. The administrator should be choosing among the `roles/claude.*` roles here. The same difference works as a diagnostic: finding these three role names in a project indicates the Anthropic-managed platform and not Vertex AI.